Long text that recurs in many transcripts would otherwise be copied repeatedly into a hillclimb eval report on Claude Platform. The data embedded in `report.html` avoids this for any repeated string of at least 1 KB: one copy is kept under a key, and the marker `"\u0001S:<key>"` stands in for it elsewhere until `hc-adapt.js` swaps the text back at load. The key-to-string map holding those copies is `strtab`. An adapter's `state.json` never contains it.